A podcast show-notes tool stamps each Claude API request with an identifier read from a file opened in binary mode. That identifier is passed straight into a custom header. Once the project upgraded the `anthropic` Python SDK from 0.x to 1.x, the code started raising an error.

The cause is the value's type. In SDK 1.x, header values given as `bytes` raise, and this is a breaking change that requires an edit. Calling `.decode()` turns the value into a string:

```python
episode_id = b"ep-204"

# Before
headers = {"X-Episode": episode_id}

# After
headers = {"X-Episode": episode_id.decode()}
```

During the upgrade, it is worth checking each place the code supplies headers, namely `default_headers`, `extra_headers` and `with_options(default_headers=...)`, for values that arrive as `bytes` and decoding each one.